Code that depends on a public but undocumented internal of the Anthropic Java SDK may break after a minor version upgrade. Internals not intended or documented for external use can change incompatibly in a minor release, as can anything whose change is unlikely to matter in practice to the vast majority of users. These two categories are the exceptions to the SDK's general adherence to SemVer, the semantic versioning convention.